**Re-authenticating when Claude Code exits on a failed settings fetch**

Expired credentials can make the startup fetch of an organization's managed settings fail, and Claude Code may then exit, either because `forceRemoteSettingsRefresh` is on or because the client is signed in through a Claude apps gateway. Signing in again remains possible in both situations, since neither exit applies to the `claude auth` subcommands. The developer can run:

```bash
claude auth login
```